Consolidation of Agent Skills means merging narrow, workflow-specific Skills into a broader one, and it comes later in a collection's growth. Teams should begin with narrow Skills for Claude in preference to broad, multipurpose ones. A merge is appropriate only when the consolidated Skill's evaluations confirm performance equivalent to the individual Skills it replaces. As an example, `formatting-sales-reports`, `querying-pipeline-data`, and `updating-crm-records` can become `sales-operations` once that condition is met.